Users of a programming tutor report that an answer sometimes stops mid-sentence. The developer's Python code watches for errors, but the logs show none.

One cause to check is a streaming refusal, where a safety classifier stops a Messages API response as it streams. The stream closes normally with no error event and ends with `stop_reason` `"refusal"`. The stop reason comes only at the end, so read it from the final message. This Python SDK example uses `claude-opus-5-6`:

```python
client = anthropic.Anthropic()
messages = [{"role": "user", "content": "How do I prevent buffer overflows in C?"}]

with client.messages.stream(
    model="claude-opus-5-6",
    max_tokens=1024,
    messages=messages,
) as stream:
    for text in stream.text_stream:
        print(text, end="", flush=True)
    response = stream.get_final_message()

if response.stop_reason == "refusal":
    messages.pop()
    print("\n[This response was stopped. Try rephrasing your message.]")
```

Removing the declined turn matters: while it stays in the history, later requests to the same model keep getting refusals.